Claude for Manufacturing, Anthropic's plugin for manufacturers, has skills that are built to end with a user's review before work reaches a customer or supplier. An estimator checks and releases a quote, and a quality engineer verifies a fix for the corrective action report. To support that review, Claude can link figures and claims back to the underlying data and documents.